**Q: I like the little welcome message my terminal prints, but it's breaking my Claude Code hook's JSON output. Do I have to delete it?**

Keep it, but make it conditional. Wrap the `echo` statements in your profile so that only interactive shells run them:

```bash
# In ~/.zshrc or ~/.bashrc
if [[ $- == *i* ]]; then
  echo "Shell ready"
fi
```

The variable `$-` holds the shell's flags, and the letter `i` among them marks an interactive shell. Claude Code runs hooks in non-interactive shells, so the test fails there and the echo is skipped. Your hook's stdout then begins with `{`, which Claude Code needs (unless the hook is async) in order to read the output as JSON instead of plain text.